Claude Sonnet 5.6, whose Claude API ID is `claude-sonnet-5-6`, carries a base price of $2 per million input tokens and $10 per million output tokens. Those rates are half of what Claude Opus 5.6 charges ($4 and $20). Anthropic rates Sonnet 5.6 as Fast in comparative latency, a rating relative to the current lineup, and describes it as the best combination of speed and intelligence.